**Q: Before we let Claude watch production and respond on its own, what should already be in place on our side?**

Claude Academy's AI-native SDLC playbook lists four prerequisites for its Stage 6 monitoring loop:

1. **intent.md**, the Stage 1: Plan format for describing work, which gives the loop a structured output to restart from.
2. **Claude-accelerated PR reviews.**
3. **Hooks as an action boundary.**
4. **A rollback path for CI/CD**, which the highest autonomy tier invokes.

That highest tier is 3σ, reached when a metric reads more than three standard deviations above its mean. There Claude may act, but only by opening a PR into the review gate or triggering a pre-approved runbook, such as `rollback-deploy` in the playbook's example.